**Q: My Compliance API export has a workspace update with type `max_members` and a blank `current_value`. That means the data got lost, right?**

No, the blank value has a defined meaning. In a `platform_workspace_updated` activity from GET `/v1/compliance/activities`, the update types that start with `max_` are limits, and an empty value means the workspace has no such limit. Four types follow this rule: `max_api_key_age_hours`, `max_api_keys`, `max_members` and `max_oauth_apps`.

Your entry therefore says the workspace had no member limit immediately after the change. The same reading applies in the other direction: an empty `previous_value` on one of these types means the workspace had no such limit immediately before the change. Treat empty as "no limit" in your parser, not as zero or missing data.